**Parallel tool calls and the batch tool (Claude with Amazon Bedrock)**

When Claude wants an application to run a tool, it replies with an assistant message containing a tool use part, which is a request for one tool call. A message is not limited to one such part. Claude can natively ask for several tools at the same time, placing a separate tool use part in the message for each call.

Calls can be parallelized this way when none of them depends on another. Consider the question "What is March 12th, 2025 + 50 days? Also, what is March 12th, 2025 + 100 days?" Neither sum needs the other's answer, so Claude could return one message with two `add_duration` tool use parts, one for 50 days and one for 100 days.

The native ability is not always used. The Claude Academy course "Claude with Amazon Bedrock" notes that some versions of Claude, which it does not name, parallelize less than a developer would expect. They often make independent calls one after another, and that is less efficient than making them together.

A batch tool addresses this gap. It is a tool that the developer defines, and its job is to invoke multiple other tools simultaneously. Offering one greatly increases the chances that Claude makes multiple tool calls in a single message, though it raises the likelihood rather than guaranteeing the result. The pattern is particularly useful in workflows with multiple independent operations that can be executed at the same time, where it can significantly improve the efficiency of tool calling.